**`code`, `iss` and `state`: the callback's query parameters**

`code`, `iss` and `state` are the three query parameters that `auth.claude.com` adds to an app's redirect URI once a user approves the app in Sign in with Claude, a Beta Service. The `code` is a one-time code:

```text
https://app.example.com/claude/callback?code=AUTH_CODE&iss=https%3A%2F%2Fidentity.anthropic.com%2Fusers&state=RANDOM_STATE
```

A user who declines is also sent to the redirect URI. That request has no `code`. It has `error=access_denied` and an `error_description`, and it still includes `iss` and `state`.